**Microsoft Graph tokens that last about 28 hours but can end in minutes**

Three events cut off the Microsoft Graph token of Claude Desktop's bundled Microsoft 365 connector within minutes: an administrator revokes sessions, an administrator disables the account, or the token is used from outside the network in a tenant that enforces a location or compliant-network Conditional Access policy. Otherwise such a token can live up to about 28 hours. These are Continuous Access Evaluation-capable tokens. Since v1.49585.0 (2026-09-08), the connector asks for them whenever the `"server": "microsoft365"` entry in `managedMcpServers` has `continuousAccessEvaluation` enabled, its default state.